To find out why deliveries fell, or to see how opens, clicks, and conversions are doing in Customer.io, a user can have Claude analyze those figures and diagnose deliverability. The same user can have Claude take an email from draft through QA to publication in Design Studio, which is part of Customer.io. Both kinds of work are handled through the Customer.io connector listed in the Claude marketplace.